**Worked Example: One Outbound Call Through Smart Embed**

Suppose an agent opens a CRM web app and places a call with Zoom Phone. The steps below follow the phone skill in the partner-built Zoom plugin from Anthropic's knowledge-work-plugins GitHub repository.

*The setup.* Smart Embed is an iframe served from applications.zoom.us. The agent's UI and this iframe communicate by postMessage events. The iframe supplies an event stream and call controls to the CRM web app, which bridges those events and keeps track of UI state.

*Preparing the interface.* The app first loads the Smart Embed iframe or script. Nothing is configured yet, because the next step is to wait for `onZoomPhoneIframeApiReady`. After that, the app sends `zp-init-config` and registers its event handlers. The skill names this stage Initialize UI.

*Placing the call.* In the Engage stage, calls and SMS are started via `zp-make-call` or `zp-input-sms`, so the agent's call begins with `zp-make-call`. The app then receives `zp-call-*` events. The same stage also lists `zp-sms-log-event` among the events an app receives, along with optional AI, contact and notes events.

*Keeping a record.* The Persist stage has two parts. The app stores snapshots of the events, and each snapshot is keyed by `callId`. When the call is over, the app reconciles what it stored to call history or call element records.